**`anthropic-version` and `anthropic-beta` on Get Slack Channel**

`anthropic-version` and `anthropic-beta` are the two optional headers accepted by the Claude API's beta Get Slack Channel endpoint, which retrieves a Slack channel set up for Claude Tag. The first is a string, and the second is an array of AnthropicBeta values. Anthropic's example request for the endpoint sends them with these values:

```
anthropic-version: 2026-10-21
anthropic-beta: experimental-claude-tag-2026-10-21
```